# Troubleshooting: a Claude Enterprise member starts on an unexpected default model

**Symptom:** You set a default model for the organization or for a custom role, but a member's sessions start on a different one. Check these causes.

**The member's role isn't "Custom."** A custom role's default reaches only members whose role is set to "Custom." Anyone with the User, Admin, or Owner role follows the organization default from Organization settings > Models.

**The role never chose a model.** Open the role's Models tab. Default model reads "Organization default" unless a specific model was picked. If the model you want can't be selected, the role doesn't have access to it.

**Several roles compete.** When a member's groups have custom roles with different default models, the most capable one is used. Model family (Haiku, Sonnet, Opus) is compared first, and within a family the more recently released model takes precedence.

**Claude Code has a managed `model`.** When `managed-settings.json` sets `model`, Claude Code CLI and IDE start on that model and ignore the default in Organization settings > Models.

**The CLI starts on a model outside `availableModels`.** This happens when the `availableModels` list in `managed-settings.json` omits the default model. The Claude CLI then bypasses the list and starts on the selected default, unless `enforceAvailableModels` is set.

**The CLI is too old.** Claude Code CLI versions earlier than 2.1.199 don't pick up the organization default.

**The member switched models.** By default, Claude starts the next conversation on the model the member last used, unless Always start with the default model and effort level is on.